**The `multiagent` field: merge or replace**

`multiagent` is the agent field in Claude Managed Agents (beta) that lets an agent hand work to other agents. How an update treats it depends on the type of two blocks: the one stored on the agent and the one in the request.

| Stored block | Update | Result |
| --- | --- | --- |
| `multiagent_20261001` | `multiagent_20261001` | Merged |
| `multiagent_20261001` | `coordinator` | Replaced |
| `coordinator` | `multiagent_20261001` | Replaced |
| `coordinator` | `coordinator` | Replaced |

A replacement swaps out the stored block as a whole.